# Incident review: a trip-planning chat that started slower after a cleanup

**Symptom.** A trip-planning assistant on the Claude API holds long conversations and has many tools. After a cleanup intended to speed it up, users often waited longer for replies to begin.

**Background.** The delay before a reply begins is time to first token (TTFT). It rises with every uncached input token, on each call that sends the token, so anything that turns cached input back into uncached input works against this product.

**Finding 1: small, frequent clears.** The team had adopted context editing, which clears older conversation content on the server. It was removing a little content very often. Since each clear restarts the prompt cache at that point, the restarts kept recurring with little removed in return. The correction was to clear more at once, and to add eval cases checking that Claude still recalled earlier details such as the traveler's dates.

**Finding 2: a mid-conversation rollout.** Shorter `system` text and a reduced `tools` list were pushed into chats already under way. Edits of this kind should be made between conversations, and the deployment now applies them to new chats only.

**Finding 3: deferral that added a step.** The team deferred its tool definitions with tool search, which keeps them out of the context until the model loads those it needs, and moved instructions into skills, which do the same job for instructions. Prompts became smaller, but some requests gained an extra call, and the model spent turns fetching guidance it had previously read inline. Both are known risks of deferring input.

**Follow-up.** Each deferred item is now compared on the eval with its inline version, and only those that hold up stay deferred.